**Redemption modes when a token must continue the response**

`strict` and `best_effort`, the redemption modes of the Claude API's fallback credit beta, differ when a token must continue the response. Continuing means that the retry on another model includes the refused response's partial `content`. If the token requires this and the retry doesn't do it, `strict` returns a 400 error. `best_effort` serves the retry instead, with the result that server tools run again and are billed again.